**Q: So a `/semester-handoff` memo bundles the full text of the filings and the whole client call history, and the next student needs nothing else?**

It does not. In Anthropic's legal-clinic plugin, the `/semester-handoff` memo template lists drafted and filed documents as "Pointers, not content." Each line gives a date, document type, path or file reference, and status:

```markdown
- [Date] [Document type] — [path or file reference] — [status: filed / drafted / in review queue]
```

Communications get similar treatment. The memo carries only a three-line summary of recent contact patterns, and the incoming student is expected to read the full log for the case at `client-comms/[case-id]/log.md` under `~/.claude/plugins/config/claude-for-legal/legal-clinic/`.